**Does the tunnel's proxy rewrite request paths, or do I have to know the real one?**

You have to know the real one. The proxy, Anthropic's routing component that runs in your network as part of an MCP tunnel (research preview), forwards the path exactly as it arrives. That splits the URL in two. The host is the tunnel's part and has the form `<subdomain>.<your-tunnel-domain>`. The path is the upstream MCP server's part. A FastMCP server on the `streamable-http` transport serves at `/mcp`, which gives a URL like `https://echo.YOUR_TUNNEL_DOMAIN_HERE/mcp`. Other servers might answer at `/` or at a custom path, so look it up in that server's documentation.